If an organization uses zero data retention, picking a Claude model involves more than comparing capability, price and latency. The data retention requirements should be reviewed first, ahead of the decision. Among the four latest Claude models, the two for which Anthropic calls for this check are Claude Fable 5.2 (`claude-fable-5-2`) and Claude Opus 5.6 (`claude-opus-5-6`).